**I'm new to building agents on the Claude API and saw something called task budgets. What kind of app is it actually for?**

Task budgets (beta) suit agentic workflows in which Claude makes several tool calls and decisions before it finalizes its output and waits for a person to respond. The budget is an advisory token allowance for that whole loop, and supported models such as `claude-opus-5-6` pace themselves against it.

Three situations call for one:

1. The task has a long horizon, and you want Claude to regulate its own token spend.
2. Each task has a predictable cost or latency ceiling that you need to enforce.
3. You would like Claude to wrap up cleanly near the limit, by summarizing findings or reporting progress, instead of being cut off in the middle of an action.